The training/coaching session app scenario in the Zoom plugin's Android Meeting SDK skill accounts for SDK upgrades. It uses migration-safe handling for SDK enums that get renamed from one upgrade to the next. The Zoom plugin is a partner-built plugin for Claude in the anthropics/knowledge-work-plugins repository, and this is the third of its three high-level Android scenarios.